**Starting and stopping the Zoom Meeting SDK in a Linux bot**

Before authenticating or joining, the Linux Meeting SDK bot example in the Zoom plugin (anthropics/knowledge-work-plugins) brings up the SDK with three settings: the domain `https://zoom.us`, English as the language, and logging enabled by default. These go into the `strWebDomain`, `emLanguageID` and `enableLogByDefault` fields of an `InitParam`, which is handed to `InitSDK`. A failed initialization ends the program. Teardown happens in two calls, first for the bot and then for the SDK through `CleanUPSDK()`.

```cpp
initParam.strWebDomain = "https://zoom.us";
initParam.emLanguageID = LANGUAGE_English;
initParam.enableLogByDefault = true;
SDKError err = InitSDK(initParam);   // exit if err != SDKERR_SUCCESS

// at shutdown
bot.cleanup();
CleanUPSDK();
```